# Timeline of a Contract Reasoning run

Contract Reasoning (`skills/contracts`) is a skill in Anthropic's experimental Claude for Healthcare plugin that answers plain-English questions across a corpus of contracts. One file, `SKILL.md`, holds the whole flow, and the session the user is talking to runs it. Anyone who wants to understand or change run behavior reads or edits that file. The stages run in this order.

1. **Bootstrap.** The flow begins here.
2. **Plan.** The session turns the question into a research brief, shows a plan in chat and waits for the user's go-ahead. This is the flow's one confirmation pause.
3. **Scope.** This stage sits between the plan and the sweep.
4. **Sweep.** The sweep is the pass that reads the contracts. The script `sweep.mjs` launches one `claude -p` extraction per document, with no tools available to it. The rows it produces are verified through the engine, the plugin's local server, exactly as rows written by reader agents are. When `sweep.mjs` cannot finish a document, the coverage gap check passes it to reader agents.
5. **Triage.** This is the last stage before the answer.
6. **Chat answer.** Like the plan, the answer arrives in chat. It is composed from verified findings, and facts are backed by quotes that were substring-verified against the contract when inserted. The skill's Security notes record one narrow exception: `judged` citations, used for non-contiguous evidence such as table cells, are model-attested instead.

After the answer, the record of the run remains available. Findings, citations, judgment calls and learned facts all stay in the local SQLite database and can be queried through the `sql` tool. Nothing else is written.